Alphabetical order is used whenever Anthropic's small-business plugin names several connectors in one list. An owner's books can sit in MYOB, NetSuite, QuickBooks, Xero or Zoho Books; wages can run through Gusto or QuickBooks Payroll; payments can come through PayPal, Square or Stripe; and orders and stock can be held in Shopify or Square, so Square appears in two categories. These groupings (accounting ledger, payroll, payments, and storefront and point of sale) come from the table of peer connectors in `shared/connector-neutrality.md`.